Months after launch, the author of a crossword generator finds that her earliest test conversations with the clue-writing agent still exist. She had assumed that each one vanished once the puzzle was done.

This is expected in Claude Managed Agents (beta). Each long-running interaction is a session, a stateful resource, and its transcript persists until the developer deletes it. Managed Agents, webhooks included, is not eligible for zero data retention (ZDR), apart from self-hosted Managed Agents under Legacy ZDR.

Cleanup is therefore her own step. A webhook, which notifies her server of major state changes, can prompt it: `session.status_idled` fires when the agent awaits input. With the Python SDK, she fetches the session by ID:

```python
if event.data.type == "session.status_idled":
    session = client.beta.sessions.retrieve(event.data.id)
```

Here `event` is the verified delivery and `client` is `anthropic.Anthropic()`. If the puzzle is finished, she keeps what she needs and deletes the session.